Analysts at a consulting firm report that one entry in their model picker has no way to adjust how hard Claude thinks. The entry is a name that the firm's gateway team invented for routing, `acme-claude-sonnet`.

Claude Desktop on third-party (3P) shows no **Effort** control for a model ID that doesn't name a specific Claude model, such as a gateway routing alias, so users can't change its effort level. The fix is `behavesAs`. Set it on the alias's `inferenceModels` entry to the ID of the Claude model behind it, and the alias gets that model's controls.

```json
{
  "inferenceModels": [
    { "name": "acme-claude-sonnet", "behavesAs": "claude-sonnet-5" }
  ]
}
```

In the in-app configuration window, the administrator enters the same ID in the model's **Claude model behind this ID** field. The feature requires Claude Desktop 4.29.0 or later.